**What goes in `{target}` when I want a plugin setting for one group? I only know what the group is called.**

Use the group's ID, which starts with `rbac_group_`. You find it with `GET /v1/organizations/rbac_groups`, a call that needs the `read:rbac_groups` scope. The Claude Enterprise Plugins API then uses one path for both group operations on an organization-owned plugin:

```
POST   /v1/organizations/plugins/{plugin_id}/installation_settings/{target}
DELETE /v1/organizations/plugins/{plugin_id}/installation_settings/{target}
```

`POST` gives the group its own installation setting, meaning a value such as `auto_install` that decides how its members get the plugin. `DELETE` takes that setting away, after which the group follows the organization-wide value again. Both calls require the `write:plugins` scope on an Enterprise Admin API key.